# Practice problems: the Anthropic Terraform provider in operation

Each problem assumes a configuration that manages Claude Platform with `anthropics/anthropic`.

**Problem 1.** A configuration outputs only a Managed Agents agent's `id`. Can an application start a session from that?

*Answer.* Not yet. A session needs two values, and `environment_id` is the missing one. Add it as an output.

**Problem 2.** The session must also use a specific agent version, a vault and a memory store. Which extra values should the configuration output?

*Answer.* The agent's `version`, the `vault_ids`, and the memory store to mount, which the request lists under `resources`. All three are optional for a session in general, and they are output here because this session uses them.

**Problem 3.** The connection drops while the provider is creating an object, and the apply stops. Is the absence of a retry a bug?

*Answer.* No. For most creates, the provider intentionally makes no second attempt after a dropped connection or a server error, to avoid duplicates. The object might exist while Terraform state, the record of managed objects, lacks it. Look for the object and import it if you find it, since the next apply can otherwise fail or make a duplicate.

**Problem 4.** To share state with a second machine, a developer stages a `.tfstate` file for commit. The CI job also uploads its saved plan as an ordinary build artifact. What needs to change?

*Answer.* Both. A `.tfstate` file must never be committed, and state belongs in a remote backend that only the applying pipeline can read. The saved plan counts as a secret, as does any other state or plan artifact in CI.